**Claude on Google Cloud: two paths and what the newer one provides**

Claude can be used on Google Cloud in two arrangements, which differ in who processes the data. In Claude Models on Google Cloud (Google managed), the data processor is Google. In Claude Models on Google Cloud (Anthropic managed), Anthropic runs the service and serves as the data processor.

The Anthropic managed offering became generally available on October 22, 2026, according to Anthropic's announcement of that date. It pairs the complete feature set of the Claude Platform with three things from the customer's Google Cloud relationship: IAM credentials, billing, and commitment retirement, which is the drawing down of an existing Google Cloud commitment through Claude usage. The Google managed offering remained available alongside it.

On the access side, the Anthropic managed offering accepts the Google Cloud IAM credentials that a customer already has. IAM stands for Identity and Access Management. Because existing credentials work, teams can remain inside the tools and permissions that they manage today.

On the feature side, customers get the full set of Claude API features, and they get additions without a delay: a new feature or beta ships on the Anthropic managed offering the same day that it goes live on the native Claude Platform. This timing reflects the audience for which the offering was built, namely customers who want day zero access to all Claude Platform features, whether in beta or generally available. In Anthropic's words, it is "best for customers who want full Claude Platform feature parity, accessed through Google Cloud."